A manufacturer runs its maintenance-planning agent in sandboxes on its own machines, close to the factory's scheduling systems. The agent should remember recurring equipment quirks between runs, and the infrastructure lead asks whether she has to set up some network-mounted folder for that.

With Claude Managed Agents, the quirks belong in a memory store, a beta feature holding text documents that persist across sessions. On self-hosted sandboxes the store's directory is not a live mount. Instead, the environment worker downloads every attached store into the sandbox before the agent's tools run, and it then keeps that local copy in sync with the store. The agent sees a directory of files, and what it touches is the synced copy.

Platform matters here: sessions on self-hosted environments can't use memory stores on Claude Platform on AWS or on Claude Models on Google Cloud (Anthropic managed).